Priya keeps one JSON score file per retrieval experiment, and her homemade chart script crashes whenever a teammate forgets a field. She wants incomplete files dropped instead of breaking the comparison.

The Python helper `plot_performance` in the Claude Cookbook guide "Retrieval augmented generation" (published July 2, 2024) handles this. Retrieval augmented generation (RAG) means feeding Claude retrieved documents to answer from. Before plotting, the helper checks every result for five metrics:

```python
required_metrics = [
    "average_precision",
    "average_recall",
    "average_f1",
    "average_mrr",
    "end_to_end_accuracy",
]
for result in results.copy():
    if not all(metric in result for metric in required_metrics):
        print(f"Warning: {result['name']} is missing some required metrics. Skipping.")
        results.remove(result)
if not results:
    print("No valid results remaining after validation.")
    return
```

A result lacking any one key is skipped with a warning. If nothing survives, the function prints that final message and draws no chart, so Priya should check her key names when no plot appears.